There is no balance to top up and no commitment to draw down when you run Claude through Claude Platform on AWS. Each hour's usage is metered, and a month's usage is invoiced afterward on the AWS bill through AWS Marketplace. The unit that usage is expressed in is the Claude Consumption Unit, abbreviated CCU, and it is not a prepaid credit.